**Refreshing a chart in Claude Docs**

Claude Docs, which creates rich-text living documents on Claude's paid plans, refreshes chart data only on request. To bring a chart up to date, ask Claude to pull fresh data from your connected tools and update the chart. A request can be as plain as "pull the latest numbers from my connected tools and update this chart." No refresh happens automatically, so make the request whenever current figures matter. On Team and Enterprise plans, the doc experience must be turned on by an admin.